**My script builds Bedrock IDs as "anthropic.claude-" + family + version. It produced `anthropic.claude-opus-4-6`, which doesn't match the listed ID. What did I miss?**

Claude Opus 4.6 breaks the pattern. Its base model ID on Amazon Bedrock ends in `-v1`: `anthropic.claude-opus-4-6-v1`.

Your template, `anthropic.claude-{family}-{version}` with no suffix, does fit most Claude models, including `anthropic.claude-fable-5-2`, `anthropic.claude-opus-4-7`, `anthropic.claude-sonnet-4-6` and `anthropic.claude-haiku-5-5`. Notice that Claude Sonnet 4.6 has no suffix even though Claude Opus 4.6 does. Four other models, Claude Haiku 4.5 and the deprecated Opus 4.5, Opus 4.1 and Sonnet 4.5, carry a date and `-v1:0`, so the script needs exceptions for them too.

A request normally needs a routing prefix in front of the base ID, as in `global.anthropic.claude-opus-4-6-v1`.